After editing her settings to turn off Claude Code's built-in `/ship`, a QA analyst named Fatima restarts and hesitates. Her own `/ship` command files a release checklist, while the built-in one opens a pull request, and she doesn't want to run the wrong one just to find out which is active.

She can check without running anything. Typing `/` at the Claude Code prompt brings up the command menu, and there she looks for her custom command's description or first line. Seeing her own text confirms that the custom command loaded.

The check works the same way for a custom `/steward`, and it applies whether she turned off the built-in `/ship` with `"ship-local": "off"` under `skillOverrides` (v2.1.333 or later) or both built-ins with `CLAUDE_CODE_DISABLE_SHIP` (v2.1.331 or later).